**Want to smoke-test Agent Skills in Python before lunch. Something copy-pasteable?**

This call to the Claude Messages API, using the Anthropic Python SDK and `claude-opus-5-6`, asks for a presentation with Anthropic's pre-built `pptx` Skill:

```python
client = anthropic.Anthropic()

response = client.messages.create(
    model="claude-opus-5-6",
    max_tokens=4096,
    container={
        "skills": [{"type": "anthropic", "skill_id": "pptx", "version": "latest"}]
    },
    messages=[
        {"role": "user", "content": "Create a presentation about renewable energy"}
    ],
    tools=[{"type": "code_execution_20250825", "name": "code_execution"}],
)
```

Two arguments make it a Skills request. `container` names the Agent Skill by source, ID, and version, and `tools` supplies the code execution tool that Skills run on. No upload is needed, since `pptx` is available to all users. The generated file comes back as a `file_id`, which you download with the Files API.